Passing the last quiz of the course is what triggers the reward in Claude Academy's AI Fluency for Builders: a completion badge placed in the learner's account. A person who wants this badge therefore has to take the final course quiz and reach a score of at least 80%. Reaching the quiz page is not the condition; the badge follows a pass.